Procurement at a mining equipment dealer has already chosen how the company reaches Claude, and that provider has no server-side way to hand a refused request to another model. The Java developer of the dealer's parts advisor, which runs on Claude Fable 5.2 (`claude-fable-5-2`), is sketching a retry loop to fill the gap.

The Claude Java SDK ships a class for this case: `BetaRefusalFallbackInterceptor`. It provides refusal fallbacks on the client side and is meant for providers without server-side support. It takes the place of the `fallbacks` request parameter, a beta feature that needs the header `server-side-fallback-2026-07-01` and works only where the server supports it.

Skipping both leaves a gap, because fallbacks are opt-in and a refused request without them simply stops. A worked example is in the Java SDK repository at `anthropic-java-example/src/main/java/com/anthropic/example/FallbacksExample.java`.